**`vN/change.*` and `report.html` in a hill-climbing round**

`vN/change.*` is where a round of `/claude-api hillclimb` records the change it applied to the Claude-powered app, with `vN` being that round's directory. It is written after the change is made and before the eval runner is launched. `report.html` comes at the other end of the round: once the eval has finished, the report builder regenerates it, in either its full or lite form. The user is then told the score and the report's path.